The command `ant auth print-credentials --access-token` is part of `ant`, the Claude Platform CLI, and it prints the access token of the active profile. When that token has already expired, or is close to expiring, the command refreshes it first and then prints it. A shell script or HTTP client can send the result to the Claude API as a bearer token in the `Authorization` header:

```bash
TOKEN=$(ant auth print-credentials --access-token)
```

The token comes from credentials set up with `ant auth login`. CI jobs should use Workload Identity Federation instead.